**Q: I use RingCentral all day and I'm tired of switching windows to check things. If I add the RingCentral Phone plugin to Claude, what can I actually look at from there?**

Going by its Claude marketplace listing, RingCentral Phone covers six everyday tasks. You can catch up on calls you missed, search through your SMS conversations, and review the details of voicemails and messages. You can also check call recordings or AI notes, look up contacts, and see user presence. The listing frames all of this as something you do "without jumping between tools", which is the window-switching problem you describe. The plugin is a beta aimed at individual users, and the information it retrieves comes from your own RingCentral account.